**My MCP server records spans whose Claude API parent never appears in our backend. How can the server know when to skip recording?**

Read the sampled flag in the `traceparent` that your server receives in `params._meta`. When a request's `traceparent` header has the sampled flag off, the Claude API emits no OpenTelemetry span for that request, which would leave your server's spans without an API span above them.

The API still sends the `traceparent` to your MCP server in that case and keeps the flag off. Your server can check the flag and decide whether to record its own spans. This applies to servers connected with the Messages API's MCP connector or the Managed Agents MCP connector.